After a week of testing a recipe-scaling assistant, a developer assumes that her trial conversations vanished when each run ended. She is writing an architecture note for her team and wants to describe correctly what remains.

Her assistant runs on Claude Managed Agents (beta), using sessions, each an agent instance within an environment that keeps its conversation history. Sessions are stateful resources, and their transcripts persist until she deletes them. A week of trial runs therefore leaves a week of transcripts, and removing them is an action she has to take.

Her note should also record the feature's Zero Data Retention (ZDR) status. Claude Managed Agents is not eligible for ZDR. There is one exception: self-hosted Managed Agents under Legacy ZDR.